**How is Claude's text editor tool billed?**

*I'm new to Claude Platform and want Claude to edit files through the Messages API. Is there a fee per edit, or some separate plan for the text editor tool?*

The text editor tool, which lets Claude view, create and modify text files, shares its pricing structure with the other tools you can give Claude. You pay the standard input and output token prices of the Claude model you call, so the rate follows your model choice.

On top of those base tokens, the tool needs some additional input tokens of its own. With `text_editor_20250728`, that is 974 tokens on Claude 4.7 and later models and Claude Mythos Preview, and 745 tokens on Claude 4.6 and earlier models.